The recall check on SWE-bench Pro is how Anthropic's "Optimizing for cost and intelligence" page for Claude Platform deals with possible training exposure on that benchmark. Recall here means a model reproducing parts of a public task from training. SWE-bench Pro comes from Scale AI's 2025 paper "SWE-Bench Pro: Can AI Agents Solve Long-Horizon Software Engineering Tasks?". A model judge found strong signs of recall on some problems, and Anthropic recounted cost and score comparisons on the subset without them.